A marketing designer at a boutique advisory firm opens the weekly deal slide and finds it almost all black, white and gray. She asks whether someone forgot the gradient background and the accent bars.

Nothing was forgotten. The funding-digest skill in the S&P Global plugin prescribes a minimal, monochrome-first slide that should feel like a high-end financial brief, with black, white and gray dominating.

Color has two permitted jobs. It may carry meaning, such as a red indicator for a down round (a round with a downward pricing trend) or a green indicator for a standout metric. It may also appear where a reader would naturally expect it, which means company logos. The skill says never to use color for purely decorative purposes, and it names background fills, accent bars and gradient effects as examples.